**How to run a Parameter Inventory**

The Parameter Inventory is Phase 1 of the Parameter Fixation Strategy, a reference file in the scientific-problem-selection skill of Anthropic's Bio-Research plugin. It is allotted 10 minutes and shows how much of a research idea is already locked in. Parameters are the choices that define a project. The strategy names eight common ones (system, question, tool or method, application, output, collaborators, timeline and resources), and the inventory table covers six, leaving out output and collaborators.

**Step 1. Fill in the table.** Write down your choice for System, Question, Tool/Method, Application, Timeline and Resources. Mark each one FIXED (must stay) or FLOATING (could change), abbreviated F and FL.

**Step 2. Count the fixed entries.** If the number is above two, you may have over-constrained the problem.

**Step 3. Give a reason for each fixed entry.** The skill offers five:

- A. Your expertise or passion
- B. Lab resources or capabilities
- C. Advisor requirements
- D. You think it's the "best" solution
- E. Historical accident, meaning you started this way

**If the count is high.** The same threshold of more than two appears later in the workflow, in the Phase 3 diagnostic called the Goldilocks Test. Its questions for an over-fixed project are a useful follow-up. Ask whether you are forcing a match between a technique and an application, whether the failure of one assumption would bring everything down, and whether you are more attached to how the work is done than to what it achieves. Check also whether your project summary fits the pattern "Use X to do Y in Z," which the skill lists as another sign of too many fixed parameters.